**Letting a mod's pane take over the terminal**

A Claude Code mod whose pane needs the whole terminal can have it in fullscreen mode, and Esc is the key that ends the takeover. Its `Client` can also receive keystrokes from the first moment. Version 2.1.334, released on December 1, 2026, made this possible through two additions: `autoFocus` on `Client` and this placement value:

```
placement: "full"
```